**Permission prompts from background agents in the TypeScript Claude Agent SDK**

Background agents used to auto-deny permission prompts in the Claude Agent SDK for TypeScript. Release 0.3.186 changed that, so the prompts reach the host's `canUseTool` permission callback, and stdin stays open for as long as background tasks run. In that same release, `can_use_tool` control requests gained a new field named `agent_id`.